**`user_tool_confirmation` (Managed Agents, Rust)**

`BetaManagedAgentsEventParams::user_tool_confirmation` builds the reply to a paused tool call in a Claude Managed Agents session (beta, Rust SDK). It takes the call's ID and a `BetaManagedAgentsUserToolConfirmationResult`, either `Allow` or `Deny`. Send it when an `AgentToolUse` or `AgentMcpToolUse` event has an `evaluated_permission` of `Some(Ask)`. Below, `call` is that event's payload, `events` is `client.beta().sessions().events()`, and `approve` is a function you write.

```rust
use anthropic::types::beta::sessions::events::{
    BetaManagedAgentsEventParams as UserEvent,
    BetaManagedAgentsUserToolConfirmationResult as Decision, EventSendParams,
};

let decision = if approve(&call.name, &call.input) { Decision::Allow } else { Decision::Deny };
let event = UserEvent::user_tool_confirmation(&call.id, decision);
events
    .send(EventSendParams::builder().session_id(&session.id).events([event]).build())
    .await?;
```